**`fromEnv()` and credential discovery in the Anthropic Java SDK**

`fromEnv()` configures an Anthropic Java SDK client from its surroundings. Besides reading system properties and environment variables, it can find a credential from a CLI sign-in or from Workload Identity Federation. You therefore don't have to set the `apiKey` or `authToken` option explicitly. The client does need some credential to call the Claude API, and if it has none, the API returns a 401 error.

```java
import com.anthropic.client.AnthropicClient;
import com.anthropic.client.okhttp.AnthropicOkHttpClient;

AnthropicClient client = AnthropicOkHttpClient.fromEnv();
```